**Q: Go SDK. Need the sandbox directory for an attached Claude Managed Agents memory store. Is it returned anywhere?**

Yes, on the session's memory-store resource. In Go the field is `MountPath`, and C# uses the same name. Java and PHP call it `mountPath`, and elsewhere it's `mount_path`.

Claude Managed Agents mounts each attached memory store (beta) as a directory under `/mnt/memory/`, with a folder name derived from the store's display name. Since the exact path comes back on the resource, take it from that field rather than assembling it in your own code. This applies where stores are mounted as directories. On Amazon Bedrock the agent instead reaches a store through memory tools run by the service, not through a directory in the sandbox.